Priya, a junior staffer at a nonprofit, is writing a briefing for her director, who always asks, "Where did this figure come from?" She wants help gathering recent information, but she needs to be able to trace every claim back to its origin.

Claude's web search feature addresses this through citations. Whenever Claude incorporates information from the web into a response, it provides direct citations. Anthropic's stated reason is that users can then easily fact-check the sources. In practice, Priya asks her question, reads Claude's answer, and follows the citation for anything drawn from the web to see whether the cited source supports it. Anthropic described this behavior in its March 20, 2025 announcement of web search.